**Which field identifies where something came from? A guide for the Claude Agent SDK for TypeScript**

A session receives input from several places, and each question about origin has its own field.

**If you need to know whether a delivery came from a schedule,** inspect `SDKMessageOrigin`, the type that describes a message's origin. Version 0.3.214 gave its `task-notification` member an optional `subkind: 'scheduled-trigger'`, which marks the fired prompt of a scheduled task that the user configured.

**If you need the sender and text of a peer message,** read `name` and `body` on the peer-message session event. These structured fields arrived in 0.3.205 and expose the sender's display name and the decoded message body.

**If you need to tell a forked session from a resumed one,** check the source reported to a SessionStart hook. A session that begins as a fork was reported as `"resume"` until 0.3.214 changed the value to `"fork"`. A hook that should run in both cases has to test for both strings.

**If you need to know which agent started a subagent,** use `parent_agent_id` on subagent session messages. Version 0.3.202 added it for assembling agent trees of depth 2 or greater from disk-persisted metadata.

**If you need to know which release of a plugin is loaded,** look at `version`. In 0.3.214, each plugin's manifest `version` was added both to the `plugins` entries of the `system/init` message and to the `reload_plugins` response.